When a user in Claude cannot find a Darwinbox tool they expected, the organization's settings are one place to look. Enabled modules and the tool visibility configuration, both set by the organization for the user, decide which tools appear. This condition is stated in the Claude marketplace listing for the Darwinbox plugin and applies to the tools exposed by Darwinbox's MCP server.